An online furniture store automates the setup of its internal assistant. One night the job that saves a secret for the inventory system gets a `503`, and the developer can't tell whether the secret was saved. She considers writing a cleanup routine in case a retry leaves two copies.

That routine is unnecessary when the Claude Tag API (beta, Claude Enterprise organizations only, header `anthropic-beta: experimental-claude-tag-2026-10-21`) returns the code `create_outcome_unknown`:

```text
the credential may or may not have been stored; send the request again, which adds no duplicate
```

The API was unable to confirm that the credential was added to the Bundle, the resource that holds it. She should resend the same request, and no duplicate results. If the resend returns `credential_already_exists` with status `409`, the credential named in `error.details.credential_id` is usually the one that her first request added, and nothing more is needed.